**The tool finished, but the API returned 404**

Your async tool produced its output, and the continue request delivering it failed with `thread_not_found`. The output can still reach Claude: start over with `"thread": {"type": "create"}` (beta header `message-threads-2026-08-12`), sending the full history that your application kept, with the result included. Expect possible repeats, because the replacement message thread is also short-lived and some threads return this error for each later result. The Claude Messages API's term for this resend is a replay.